**I saved a Claude Managed Agents grant from my logs and resent it a few minutes later to debug. It's already expired, and it might also carry a claim I've never seen. Is either one a bug?**

Neither is. A workload authorization grant, the JWT that Anthropic signs to identify an agent and its organization, expires no more than 45 seconds after it is issued, so a copy that is minutes old is past its `exp`. A grant you already accepted would also fail the `jti` replay check. As for an unfamiliar claim, your authorization server should ignore any claim that it doesn't recognize and carry on with the normal checks. These grants are a beta feature, available by request.